Lena, a freelance grant writer, builds project budgets in Excel and has a Claude Max plan. She has no IT department to call and wants Claude next to her spreadsheet this afternoon. A search for a product called "Claude for Excel" left her unsure which download is the right one.

She can install Claude for Excel herself, and the listing to look for is named "Claude for Microsoft 365". The steps are short:

1. Open the "Claude for Microsoft 365" listing on Microsoft AppSource.
2. Select "Get it now" to install the add-in.
3. Open Excel, activate the add-in, and sign in with her Claude account.

The add-in is generally available to Pro, Max, Team, and Enterprise plans, so her Max account works for the sign-in.